**The `check` field of `BetaExternalStorageFailedCheck` (Claude API, beta)**

The `check` field holds the name of a check that failed when the Claude API verified an External Storage, a bucket registered from the organization's own cloud account. It is meant for code to branch on, and the value is a name with no data of its own. One example is:

```
"versioning"
```

New names may be added. The value `other` stands for a check that the API does not name.